A craft brewery's recipe-scaling assistant was prototyped against the Claude API with the model string `claude-fable-5-1`. Now the company wants it running through Amazon Bedrock, and the developer assumes the same string carries over.

Amazon Bedrock names Claude Fable 5.1 differently: its model IDs have a prefix, and the prefix depends on which of two Bedrock platforms the assistant uses. On Amazon Bedrock the ID is `anthropic.claude-fable-5-1`. On Amazon Bedrock (bedrock-runtime) it gains a further leading segment and reads `global.anthropic.claude-fable-5-1`.

A small Python table keeps the strings apart:

```python
FABLE_5_1_IDS = {
    "Claude API": "claude-fable-5-1",
    "Amazon Bedrock": "anthropic.claude-fable-5-1",
    "Amazon Bedrock (bedrock-runtime)": "global.anthropic.claude-fable-5-1",
}
```

The developer picks the row that matches the deployment. Claude Platform on AWS is a separate platform from both Bedrock entries and uses the unprefixed `claude-fable-5-1`.